Scheduled routines in Claude Tag (beta) keep using the connectors that an admin attached to the Slack channel. This remains true with the personal connectors feature Anthropic announced on September 24, 2026, which lets Claude use a user's own calendar, drive or CRM accounts for requests that the user makes in a channel. Routines continue on the admin-attached channel connectors.